Admin in the Claude Console is a role that can link a cloud account (AWS, Google Cloud, or Azure) in Anthropic's Verification Portal. On a Claude Team or Claude Enterprise plan, Owner and Primary Owner can do the same. Holding the role in a single organization may not be enough: you need it in every organization that's linked to yours in the portal.